**Q: Our books show one payroll figure and Gusto shows another. My understanding is that Gusto wins in the cash-flow-snapshot forecast. Is that correct?**

That's correct. When Gusto and the ledger disagree on payroll, the cash-flow-snapshot skill in Anthropic's Small Business plugin tells Claude to trust Gusto for both timing and amount, and to say so in the output.

Whenever Gusto is connected, the skill pulls the next payroll run's date, its expected amount and the regular pay-schedule cadence. Those are the real numbers for what the skill calls the biggest fixed cost, and they are used instead of inferring payroll from recurring transactions.